Hannah has just inherited a data project from a developer who left no notes. She does not know which collections of records exist, how they are laid out or how to pull up a single entry. The data is in an Elastic Cloud Serverless project.

The Elastic Cloud Serverless plugin for Claude, listed in the Claude marketplace, includes tools whose names cover search, documents and indices:

```
platform_core_search
platform_core_get_document_by_id
platform_core_list_indices
platform_core_index_explorer
platform_core_get_index_mapping
```

Three of the five mention indices, one mentions fetching a document by its ID and one is a search tool. The plugin also includes two more tools in the same `platform_core_` group:

```
platform_core_list_inference_endpoints
platform_core_product_documentation
```

Exploring indices is one of the tasks that the listing names, which fits Hannah's first goal of learning what the project holds.